A pub-quiz platform uploads its question bank once and hands it to a separate agent session for every venue. Seeing a different file ID in each session, the developer starts multiplying the bank's size by the number of pubs and worries about running out of space.

That arithmetic is not needed. When Claude Managed Agents (beta) mounts an uploaded file in a session's sandbox, it creates a new `file_id` that references the instance of the file in that session. A fresh ID per venue is therefore expected behavior. These session copies do not count against your Files API storage limits.

The developer can keep passing the ID returned by the original upload in each new session's `resources` entry of type `file`.